If `terraform init` looks for `hashicorp/anthropic` and halts, a module that uses the beta Anthropic Terraform provider hasn't declared where the provider comes from. A declaration in the root module doesn't cover the others. Add the official address to the affected module, and leave the version constraint to the root alone. The fix is a `required_providers` entry in that module:

```hcl
terraform {
  required_providers {
    anthropic = {
      source = "anthropics/anthropic"
    }
  }
}
```